**Our Claude API invoice-parsing path has no eval. Which cost changes am I allowed to ship there?**

That depends on the kind of change. A free win, such as prompt caching, lowers what you pay without lowering output quality. You can apply one on an uncovered path, but it is measured on cost only, and your report should say so. A manual before/after spot-check of a handful of real answers can serve as its gate.

A tradeoff lever (effort, budgets or model choice) exchanges cost for intelligence, and a spot-check can never clear it. It stays an unapplied proposal until an eval covers the invoice path. An eval for some other path doesn't count, because it can't validate traffic it never exercises.